**Skills versus commands in Anthropic's knowledge work plugins: what's the difference?**

It comes down to who sets them off. In the anthropics/knowledge-work-plugins repository, skills encode the domain expertise, best practices and step-by-step workflows Claude needs to give useful help, and Claude draws on them automatically when they are relevant. Commands are explicit actions that you trigger yourself. Two examples are `/finance:reconciliation` from the finance plugin and `/product-management:write-spec` from the product-management plugin. Within a plugin, skills sit in the `skills/` folder and commands sit in `commands/`.